Before Claude can sort requests into groups, the groups have to exist. A developer therefore starts by working out which kinds of content the application might need to generate and naming a category for each kind. After that, a dedicated prompt template is written for every category. Defining categories this way is the first step in setting up a routing workflow, the Claude API pattern that sends each request to handling specialized for its type.